Installing version 2.0.0 of the Claude Python SDK, Go SDK, Ruby SDK, or `ant` CLI sets which API version your requests send by default. The same is true of version 1.0.0 of the TypeScript and PHP SDKs, version 3.0.0 of the Java SDK, and version 13.0.0 of the C# SDK. All eight clients default to Claude API version `2026-10-21`, which came out on October 21, 2026.